What happens if one parameter is given twice in a request from the Anthropic PHP SDK, once as a documented argument and once as an extra? For the body, the documented value is replaced as a whole, down to anything nested inside it, by the value in `extraBodyParams`. For the query string, avoid the duplication: set the parameter as a documented parameter or in `extraQueryParams`, never both. The two arrays are options of `RequestOptions::with()`.

```php
use Anthropic\RequestOptions;

$options = RequestOptions::with(
    extraQueryParams: ['my_query_parameter' => 'value'],
    extraBodyParams: ['my_body_parameter' => 'value'],
);
```